The job-post-builder skill's interview guide reference, part of Anthropic's small-business plugin, lists six typical competency areas for an interview guide to cover: communication and stakeholder management; problem-solving and analytical thinking; ownership and accountability; collaboration and influence; domain/technical skills; and adaptability and learning. The list is described as typical, and the reference says to adapt it to the role being hired for.